**Timestamp and actor fields on `FederationIssuer`**

The Claude API's `FederationIssuer` object, which records an OIDC provider trusted for workload identity federation, includes `created_at` and `updated_at` date-time strings for when the issuer was created and last updated. It also has `created_by_actor_id`, `updated_by_actor_id` and `archived_by_actor_id`. Each of these three holds the tagged ID, prefixed `user_` or `svac_`, of the actor that created, last updated or archived the issuer, or it is null.